**Capacity math check: self-hosted Claude Managed Agents on Postgres, `scheduler.max_concurrent_turns` at 200. Do subagent turns and workflow agents all squeeze into those 200?**

They aren't confined to that number. With `store.backend: postgres`, `scheduler.max_concurrent_turns` (`CMA_SCHEDULER__MAX_CONCURRENT_TURNS`) is the most turns that one server runs at once, and the server keeps extra slots on top of it for subagent turns alone. The extra slots number a quarter of the setting, with a floor of `4`. At 200, each server can run 200 turns plus 50 subagent turns. At the default of `128`, the figures are 128 plus 32.

Workflow agents have a separate limit of the same size as the setting, which would be 200 in your case. The setting's minimum is `1`, and it doesn't apply to the memory store.